At closing time, a florist realizes that her music is still going somewhere, though she is unsure whether it is coming from the shop computer or the tablet in the back room. She wants to carry on listening from her phone on the walk home.

Both needs are covered by the Spotify plugin for Claude, which is listed in the Claude marketplace on claude.com. The listing says that users can easily see where Spotify is playing and switch devices, so that they keep listening wherever they are.

With the plugin added to Claude, she asks in the conversation where Spotify is playing at the moment. Having seen the answer, she asks to switch to her phone and continues listening there.